# Change ticket: replace the egress gateway's certificate authority before day 825

**System:** self-hosted Claude Managed Agents on Kubernetes, with the `cma-egress` gateway on.
**Reason:** the gateway's certificate is valid for 825 days.
**Window:** a time when no session runs.

The old `egress-ca.key` file was deleted at install time, and that blocks nothing, because the procedure makes a fresh certificate authority and a fresh gateway key. It repeats the install step in full, except that each of the four `kubectl create` lines gains a suffix.

```bash
(umask 077 && openssl req -x509 -newkey ec -pkeyopt ec_paramgen_curve:P-384 -pkeyopt ec_param_enc:named_curve -nodes -days 825 \
  -subj "/CN=cma-server egress gateway" \
  -addext "basicConstraints=critical,CA:TRUE,pathlen:0" \
  -addext "keyUsage=critical,keyCertSign,cRLSign" \
  -addext "subjectKeyIdentifier=hash" \
  -keyout egress-ca.key -out egress-ca.crt)
kubectl -n cma create secret tls cma-egress-ca --cert=egress-ca.crt --key=egress-ca.key --dry-run=client -o yaml | kubectl apply -f -
kubectl -n cma-server create configmap cma-egress-ca --from-file=ca.crt=egress-ca.crt --dry-run=client -o yaml | kubectl apply -f -
GATEWAY_KEY=$(openssl rand -hex 32)
printf %s "$GATEWAY_KEY" | kubectl -n cma create secret generic cma-egress-gateway-key --from-file=gateway-key=/dev/stdin --dry-run=client -o yaml | kubectl apply -f -
printf %s "$GATEWAY_KEY" | kubectl -n cma-server create secret generic cma-egress-gateway-key --from-file=gateway-key=/dev/stdin --dry-run=client -o yaml | kubectl apply -f -
unset GATEWAY_KEY
```

OpenSSL 3.0 or later is required. Delete the new `egress-ca.key` afterward, since whoever holds it can impersonate any website to the sandboxes. Next, restart the servers and the gateway:

```bash
kubectl -n cma-server rollout restart deployment -l anthropic.com/role=server
kubectl -n cma rollout restart deployment/cma-egress
```

**Acceptance test.** Start a session with the vault that holds the `GITHUB_TOKEN` credential, which lists `api.github.com`, and have the agent run:

```bash
printenv GITHUB_TOKEN
curl -sS -H "Authorization: Bearer $GITHUB_TOKEN" https://api.github.com/user
```

The ticket closes when the first line shows a value beginning with `cma_ph_`, the placeholder, and the second returns the GitHub profile that belongs to the real token.